Marisol has three weeks before her bar exam and about forty minutes each evening after her paralegal shift. She wants a fixed batch of practice on one subject, and she wants her results to change what she studies next.

The `session` skill in the law-student plugin, part of Anthropic's claude-for-legal GitHub repository, is built for this. It runs a focused study session of N questions on a single subject, where N is the number the student picks. The session can use MBE questions, essay prompts or flashcards. The skill also tracks how the student performs and updates the study plan, so an evening of ten Evidence questions feeds into what the plan recommends afterward.

Marisol would start it like this:

```
/law-student:session Evidence 10
```